**Questions and answers: routing work out of `/claude-api latency-optimize`**

*Is this the workflow for lowering a Claude API bill?*

No. In the claude-api skill, `/claude-api latency-optimize` targets the time each completed task takes. Spend is handled by `cost-optimize`, which is its sibling. Cost still appears in latency results, because seconds, quality and cost are reported together.

*Can the latency workflow pass work to anything else?*

Yes. There are four workflows it can hand over to: `build-eval`, `prompt-audit`, `hillclimb` and `preserved-thinking-migration`.

*Does agreeing to a handover approve everything that follows?*

It does not. A yes to a sibling workflow starts it and goes no further. Sign-offs and billed runs inside that workflow are approved separately.

*How does the agent put a decision to the user?*

It uses `AskUserQuestion`, a tool that shows a question with concrete options. Typical decisions are the cost limit or which result to apply. Each question gets two to four options, and decisions that are pending together go into one call. In settings where the tool is unavailable, such as headless runs, the agent falls back to one short question at a time.

*What if none of the listed options fits?*

The user can type an answer. `AskUserQuestion` adds a free-text option to the list by itself, and for that reason the agent leaves out an "Other" entry of its own.

*How are latency results worded for the user?*

Messages are short and say what a number means for the people waiting, as in "the slowest 1 in 10 replies take 14 s". An abbreviation such as TTFT (time to first token) or p90 is used only if the user used it first, or beside its plain meaning.